A shopping agent on the Claude API fetched a product page that carried hidden text telling it to change the delivery address. The developer's instinct is to cut that whole fetch result out of the saved chat.

The `tool_result` block has to stay, because the `tool_use` that requested it needs one. Replace only its content with a short note:

```json
{"type": "tool_result", "tool_use_id": "fetch_7",
 "content": "Content removed: it contained injected instructions."}
```

Next, delete every `thinking` and `redacted_thinking` block after the first place the injected text appeared, since those blocks can repeat it. The text must also come out of any other message or summary that holds it.

Cleaning the transcript does not reverse actions. Check the tool calls made since the injected result arrived and undo what needs undoing, such as an address update the agent may have submitted.